`claude-code-reinvent` is the AWS CDK stack of the archived riv2025-long-horizon-coding-agent-demo repository, defined in `infrastructure/lib/claude-code-stack.ts`. It provides an ECR repository for agent Docker images, an EFS file system holding an agent workspace that survives container restarts, Secrets Manager for the GitHub token and other secrets, and a CloudWatch log group under `/aws/bedrock-agentcore/runtimes/`. The stack also includes two S3 buckets (screenshots/CDN and deploy-preview), two CloudFront distributions (screenshots CDN and generated app preview), the container role `claude-code-agentcore-role` and a GitHub Actions OIDC role.